**How do I get rid of the legacy `.exe` install of Claude Desktop on Windows?**

*Can I script it as SYSTEM?*

No. Remove the legacy install as each affected user, and don't use the system account or an elevated session. Provisioning the `.msix` package for Claude Desktop on third-party (3P) doesn't remove the old copy, so follow these steps:

1. Quit Claude Desktop.
2. Run this in a Command Prompt:

```bat
"%LOCALAPPDATA%\AnthropicClaude\Update.exe" --uninstall -s
```

3. Wait for the command to finish, then delete the `%LOCALAPPDATA%\AnthropicClaude` folder and the Start menu shortcut `%APPDATA%\Microsoft\Windows\Start Menu\Programs\Claude.lnk`.

Until the legacy install is gone, users who open it get only tasks without Claude's virtual machine.